**Q: A `double_click` came in from Claude's computer use toolset with no coordinate at all. Should I reject it as malformed?**

No, it's valid. In `computer_toolset_20260801`, `coordinate: [x, y]` is optional for `left_click`, `right_click`, `middle_click`, `double_click` and `triple_click`. When it's missing, click at the current cursor position.

All five also accept an optional `text` listing modifier keys: `shift`, `ctrl`, `alt`, `super` (the Command or Windows key), or a `+`-joined combination such as `ctrl+shift`. A shift+click looks like this:

```json
{
  "type": "tool_use",
  "id": "toolu_01Qg8m3XqC5aRy7tD2eS4jUg",
  "name": "left_click",
  "toolset_name": "computer",
  "input": { "coordinate": [500, 300], "text": "shift" }
}
```

Release the modifiers when the click ends. Unlike `hold_key`, which holds a key for a stated duration, `text` applies only during that click or scroll.